**Renewing with Kustomize, Argo CD or a renamed install**

No instructions for your tool at some step of a Claude Enterprise MCP tunnel certificate renewal? Argo CD and `kubectl apply` users, Kustomize included, fall back to the Helm version there. Those Helm commands assume `values.yaml` and the name `mcp-tunnel`, so an install under another install name substitutes its own name in each step and command. Docker Compose commands assume that you are in the install's deployment directory. An individual step can override any of these defaults.